Joining a Zoom Video SDK session from an iOS app depends on a token that the backend generates and then sends to the app. The partner-built Zoom plugin for Claude, published in Anthropic's knowledge-work-plugins repository, classes this token as a runtime-only value in the iOS environment variables reference of its video-sdk skill. The name that the reference gives to this backend-generated value is `VIDEO_SDK_TOKEN`.